`np.dot(tool_embeddings, query_embedding)` is the NumPy call that scores every tool against the query in the Claude Cookbook recipe "Tool search with embeddings" (Python, published November 24, 2025). The result is treated as cosine similarity, a measure of how close two embedding vectors are. That shortcut is valid because SentenceTransformer hands back normalized embeddings, and for normalized vectors the dot product and the cosine similarity are the same number.

```python
similarities = np.dot(tool_embeddings, query_embedding)
```